After an hour of comparing vinyl floors for three rental units, a property manager in Arizona has two favorites and a price for each. The owner won't decide until next week, so he wants to keep what he found. He also has a pricing question he would rather put to a salesperson.

He did the comparison with the Flume plugin for Claude, which finds and prices ceramic and porcelain tile and vinyl flooring for US projects, and the plugin handles both follow-ups. It lets users save products and instant quotes to Flume projects, so his two candidates and their quotes can be stored in a project. It also lets users send pricing requests and messages to Flume's sales team, so he can submit his question through the plugin.